**Timing of custom role changes in Claude Enterprise**

Custom role changes in a Claude Enterprise organization may take up to 15 minutes to take effect. That window includes connector permission changes, such as moving a connector from "Always allow" to "Blocked" in a role. Members may also need to refresh their browser before they see their updated access.